At a fast-moving startup, an engineer has written Claude instructions for release notes that sales and support both want. Waiting on an approver would frustrate everyone, so the founder prefers that people publish first and tidy up regularly.

The "Fully open" governance posture allows this. Users create personal skills (task instructions for Claude) and share skills and their own plugins (skill and connector bundles) with peers and across the organization. Oversight continues after the fact: admins monitor skill adoption and usage and curate plugins, and champions, the peer adoption leads in each department, run quarterly skill reviews.

The admin configures Organization settings, using Plugins & skills (Policy tab) for the policy options, as follows: Skills On, User-created skills On, Skill sharing On, and Publishing set to Open. The founder also books the quarterly reviews with the champions.